**Where does `cache_control` go when caching a PDF for Claude?**

*I want prompt caching for repeated questions on one PDF, so I put `cache_control` inside `source`, next to `data`. Is that the right spot?*

Move it up one level. In the Claude Messages API, `"cache_control": {"type": "ephemeral"}` belongs on the `document` content block itself, beside `type` and `source`. The question goes in a `text` block after it. Here is the Python SDK version, where `pdf_data` is the base64-encoded PDF:

```python
client = anthropic.Anthropic()
message = client.messages.create(
    model="claude-opus-5-6",
    max_tokens=1024,
    messages=[
        {
            "role": "user",
            "content": [
                {
                    "type": "document",
                    "source": {
                        "type": "base64",
                        "media_type": "application/pdf",
                        "data": pdf_data,
                    },
                    "cache_control": {"type": "ephemeral"},
                },
                {"type": "text", "text": "What are the key findings in this document?"},
            ],
        }
    ],
)
```